A marketing analytics team lets agents use tools from several outside services, one of which was added last week on a trial. Now a developer wants to permit an internal campaign database tool by its raw private address.

Before doing that in self-hosted Claude Managed Agents, the developer should review the whole allowlist. The list `mcp.allowed_hostnames` names the Model Context Protocol (MCP) servers, providers of agent tools, that the server may connect to. Once a private IP address is on it, the other allowed MCP servers can redirect requests to that address. A private address should be listed only if you trust those other servers.

The decision therefore depends on the trial service. If the team trusts it and the rest, the developer adds the address, applies the change, and uses it in the agent's MCP server URL, with a certificate that includes the address.